**One odd plugin, or a bad night for scan results?**

Suppose a nightly job lists plugins in a Claude Enterprise organization and a single entry has no usable scan result while its neighbors do. That entry gets flagged, as would one that stays like this over several runs in a row. Suppose instead that every scanned plugin in the response looks the same way. Results might simply be unavailable, so leave out their `content_scan` tests this time and treat nothing as changed. The Plugins API reading behind both cases is `scan_unavailable`.